**Code review: describing `src/core` in an onboarding note**

A developer wrote a short guide for teammates who read the code of the Anthropic TypeScript SDK in `anthropics/anthropic-sdk-typescript`. The draft contained this line:

> `src/core` is where the SDK keeps its private code for each API resource.

The reviewer left two comments and a suggested replacement.

**Comment 1, on "private".** This word reverses the actual status of the directory. The modules that live in `src/core` are public, so the note should call them public modules.

**Comment 2, on "for each API resource".** This phrase is also backwards. A resource is one particular part of the API, and `src/core` is defined by not being about any single one. What its modules implement is non-resource-specific SDK functionality. A teammate who followed the draft would open the directory expecting per-resource code, which is not what it is for.

**Suggested replacement:**

> In the Anthropic TypeScript SDK, `src/core` contains public modules. They implement functionality of the SDK that is not specific to a resource.

The author accepted the change and added the repository name, `anthropics/anthropic-sdk-typescript`, beside the path, so that teammates would know the description refers to the TypeScript SDK.